**Q: What's the Statement of Compliance supposed to say when the clinical-trial-protocol skill drafts a protocol, and how long is it?**

The skill's protocol foundation step (Step 2) in Anthropic's anthropics/healthcare repository tells Claude to write a Statement of Compliance targeted at about 50 lines. It must say that the trial will be conducted in compliance with three things: the protocol itself, International Conference on Harmonisation Good Clinical Practice (ICH GCP), and applicable state, local and federal regulatory requirements.

The step supplies two template statements and directs Claude to select one of them. In the skill's table of contents, the Statement of Compliance comes first, ahead of Section 1 (Protocol Summary).